**Briefing: checks and controls changed in Claude Code 2.1.316 and 2.1.317**

**Account email.** Version 2.1.317 introduced a check on web and shell tool calls. Before such a call sends the user's account email address to the network, Claude Code asks.

**Scheduled tasks.** The `/schedule` command, as of 2.1.317, warns when a new cloud scheduled task gets connectors that the user did not request, and explains how to remove them. One release earlier, 2.1.316 changed auto mode, the permission mode that checks tool calls itself. An `autoMode.allow` list that omits `"$defaults"` no longer removes the built-in rule on scheduled-task prompts.

**Agent SDK hooks.** Developers who write hook callbacks for the Agent SDK received a new option in 2.1.317:

```
onFailure: "block"
```

With it, a callback that fails blocks the action instead of letting it run.

**Server-managed settings.** For Team and Enterprise logins, 2.1.316 changed two behaviors. Settings fetched from Anthropic's API now take effect without an approval prompt, and Claude Code refuses a stored copy that does not verify.

**Amazon Bedrock guardrails.** Administrators of the Claude apps gateway can set `guardrail.input_tagging` on Bedrock upstreams from 2.1.316 onward. It wraps prompts in the input tags required by a Bedrock guardrail's prompt attacks filter. To include the system prompt in the tagging, the value is `all_messages_and_system`.